**Detecting a status change on a Claude API user profile**

A status that Anthropic reports on a beta user profile can change while the profile's last-modified time stays the same. Approvals are the usual exception: soon after Anthropic grants or withdraws one, the timestamp normally moves. For other status changes it may not, so a platform tracking an end customer should read the status field directly. The RFC 3339 timestamp that is unreliable for this purpose is `updated_at` on the `BetaUserProfile` object.